**I figured everyone should put their gateway URL in `resource` when setting up OIDC for Claude Desktop on 3P. Is that wrong?**

Yes, it applies in fewer cases than that. Inside `inferenceIdpOidc` (available since version 2.7032.0), `resource` is the access-token audience of your gateway or proxy, given as an https URL or an AD FS relying-party identifier. Use it only when two conditions both hold: `bearerTokenType` is set to `access_token`, and your identity provider supports RFC 8707.

For Entra ID, leave `resource` unset, since the scopes decide the audience there. Also plan any edit to this attribute, because users must sign in again after you change it.